A sales coordinator has Claude prepare price sheets, then opens her mail and attaches each one herself. Claude Desktop on 3P 20.10192.0 or later can do that step. When Google's Gmail or Drive server is an entry in `managedMcpServers` (the MCP servers her administrator deploys) and `mcpFileUploadsEnabled` is `true`, Claude can send files to them:

- **Gmail**: Claude attaches files to emails and drafts, up to 10 MB per file and 23 MB per email.
- **Google Drive**: Claude uploads files of about 7 MB each at most.

The key is off by default and doesn't work in a HIPAA-ready organization on the Enterprise Admin Console or in Code sessions on an SSH host. Administrators who already set it to `true` should note that Claude gains this ability as soon as a device updates.